When a bundled script imports a library, whether it can be obtained at run time depends on the Claude product in use. In Claude Code the Skill should add it locally and avoid a global install, which could interfere with the user's machine. On the Claude API nothing new can be installed while the Skill executes, so the library must already be present. Both rules belong to the runtime environment constraints of Agent Skills.